Connecting an Amazon S3 bucket that your organization owns is the action that separates a finished setup from an unfinished one. When a colleague asks whether the safeguards are active for your Claude traffic on Amazon Bedrock, answer by checking for that bucket connection. The status field can't settle the question, because Bedrock may read `enabled` while the bucket is still missing. Enterprise Frontier Safeguards (EFS), a beta on Bedrock, is live only from the point at which the bucket is connected.